Beta status with coverage of all models: that is the availability of prebuilt self-hosted workers, the Claude Managed Agents processes that poll for sessions from machines you run. A developer comparing platforms finds no difference in either value. The entry holds for the Claude API, and the second platform that shares it is Claude Platform on AWS.